**A new model that your provider doesn't offer yet**

Newly launched models can reach the Anthropic API ahead of a particular provider or region, so a full ID typed into Claude Code is worth checking against the provider's model catalog. Entering `/model` without an argument avoids the guesswork by listing what the account can use, and users on the Anthropic API can switch with a model alias such as `sonnet`. These are the remedies for Claude Code's `Model '...' not found` error.